**Where `anthropic-workspace-id` matters for a Claude Code gateway**

Every request to one particular upstream has to carry the `anthropic-workspace-id` header, so a gateway placed between Claude Code and that upstream must pass the header along. That upstream is Claude Platform on AWS, which Claude Code reaches through `ANTHROPIC_AWS_BASE_URL`. Apart from the extra header, the gateway follows the Anthropic Messages format. The same format applies to a gateway fronting Microsoft Foundry, reached through `ANTHROPIC_FOUNDRY_BASE_URL`. Having their own routing variables does not give these two platforms a separate API format.